The Claude Security launch offer, two months of promotional credits for Claude Enterprise organizations, ends at the end of the day on December 31, 2026 (UTC). That cutoff holds even when an organization's two months haven't finished. Organizations that sign up for Claude Enterprise after November 1, 2026 therefore won't get two full months of credits for Claude Security, the codebase vulnerability scanner in beta.